Thirty or more days in the Active section of `TASKS.md` is enough for a task to be flagged as stale. A past due date also triggers the flag, as does a lack of context (no person, no project). For every such task, Claude asks the user whether to mark it done, reschedule it or move it to Someday. These criteria come from the triage step of the `update` skill, which Anthropic's productivity plugin provides in the GitHub repository anthropics/knowledge-work-plugins.